Marisol runs sales for a small company that sells commercial kitchen equipment to restaurants and hotels. She wants to find new business customers, fill in their contact details and check that the email addresses work, all while working in Claude.

Enrichley, a plugin listed on the Claude marketplace, is built to find, enrich and validate B2B (business-to-business) leads inside Claude. It has four features. Company Lookalike finds and scores companies similar to one of her customers. People Search finds decision-makers at those companies. Email Finder finds and verifies their work emails. Email Validation checks addresses she already has.

To start, Marisol uses the "Add to Claude" link on the Enrichley listing at https://claude.com/marketplace/plugins/enrichley. She also needs an Enrichley account with an active subscription.